When a payment problem stops Claude API calls, the owner of a real-estate listing generator wants an email to the finance contact. The API returns 402 `billing_error` for billing or payment issues, but the developer finds no dedicated 402 class in the Anthropic Java SDK. For a status without its own class, catch the general error and compare the status:

| SDK | Catch | Compare |
| --- | --- | --- |
| Java | `AnthropicServiceException` | `statusCode()` |
| PHP | `APIStatusException` | `status` |
| Ruby | `APIStatusError` | `status` |

The listing generator catches `AnthropicServiceException`, checks whether `statusCode()` is 402, and sends the email. That catch goes after narrower status classes, because the general class catches them too. The Rust SDK identifies statuses through `ApiErrorKind` variants; for a status with no variant, compare `error.status()`.